**Our agent shouldn't have any multiagent config anymore. Leaving the field out of my update did nothing. What am I missing?**

Omitted fields are preserved when you update a Claude Managed Agents agent (beta), so leaving out `multiagent` keeps it as stored. To clear the entire block you have to send an explicit null, `"multiagent": null` in the request body. The SDK spellings are `multiagent=None` in Python, `multiagent: null` in TypeScript, `multiagent: nil` in Ruby, and `Multiagent = null` in C#. In Python:

```python
agent = client.beta.agents.update(
    agent.id,
    multiagent=None,
)
```

Put the null on the block itself. A null on a setting inside the block only resets that setting to its default.